**Q: A colleague mentioned a talk by Fiona Fung about how the Claude Code team reorganized around AI coding. She leads engineering there, correct?**

Correct. Fiona Fung spoke as Director of Engineering for Claude Code and Claude Cowork, so her title covered both products. The talk was at Code w/ Claude SF 2026, where she walked through how the team's processes and structure changed once agentic coding, in which AI agents carry out coding work, became the default way of working. Anthropic covered the talk in the article "Running an AI-native engineering org", dated June 3, 2026.